**Deleting one metadata key from a work item**

*Do I have to resend the whole metadata object minus the key I want gone?*

You don't. In the Claude API's beta Update Work Item endpoint (`POST /v1/environments/{environment_id}/work/{work_id}`), the `metadata` body parameter is a patch, typed as a map of strings. It follows three rules:

- A key set to a string is upserted: added if it's new, replaced if it exists.
- A key set to `null` is deleted.
- If you omit the `metadata` field, the existing metadata is preserved.

This body sets `foo` and removes `bar` in a single request:

```json
{
  "metadata": {
    "foo": "string",
    "bar": null
  }
}
```

Because the patch is merged, simply leaving a key out doesn't remove it. Deletion takes an explicit `null`.